**I'm new to using Claude for portfolio reviews. What numbers should I ask it to pull for each stock?**

The example FactSet prompt in Claude Academy's portfolio performance review workflow is a good checklist. For each holding it asks Claude for:

- total returns over 1-month, 3-month, YTD (year-to-date) and 1-year periods
- current price and the 52-week high/low
- latest quarterly revenue and earnings, with year-over-year growth rates
- forward P/E (price-to-earnings) ratios and consensus analyst ratings
- any recent earnings surprises

Together these cover four kinds of data: performance metrics, valuation multiples, fundamental growth indicators and forward-looking analyst sentiment. The workflow assumes that the needed integrations are enabled, and a data provider may require its own subscription or API key.